# Design note: grouping feature settings for a Claude Desktop on 3P rollout

This note organizes the managed-configuration keys that shape everyday use of Claude Desktop on 3P (third-party) into three groups. Every key mentioned is in the Capabilities category and also works with Admin Console deployments. Unless a label in its entry says otherwise, each can also be set in an MDM profile or the local configuration file, or returned from a bootstrap server.

**Main areas of the app.** Chat, tasks and Code each have a key of their own: `chatTabEnabled` (Allow Chat), `coworkTabEnabled` (Allow tasks) and `isClaudeCodeForDesktopEnabled` (Allow Code). The fourth key in this group is `desktopHome` (Desktop home). Rollout paperwork should list the identifier beside the app name, because "Allow tasks" and `coworkTabEnabled` are hard to associate on sight.

**Projects and scheduling.** Projects have three keys: `projectsEnabled` (Allow projects), `managedProjects` (Managed projects) and `projectCoordinatorEnabled` (Project coordinator). Scheduled tasks have `scheduledTasksEnabled` (Allow scheduled tasks), a different key from the `coworkTabEnabled` key behind "Allow tasks".

**Skills and plugins.** User-supplied extensions are covered by `skillCreationEnabled` (Allow user-created skills), `userPluginMarketplacesEnabled` (Allow user-added plugin marketplaces) and `userPluginUploadsEnabled` (Allow user-added plugins). The key for what comes bundled is `disableBundledSkills` (Disable bundled skills and workflows), and `skillScanningEnabled` is Skill and plugin security scanning. `disableBundledSkills` is worded as a disable setting, while the three keys for user-supplied extensions are worded as allow settings.